A different base URL and a different timeout can both be applied to one Messages call in the Anthropic C# SDK, the .NET client for the Claude API. The timeout is written as a `TimeSpan`, 42 seconds in this example, and the URL as a string; `parameters` is a `MessageCreateParams` built earlier.

```csharp
await client.WithOptions(options => options with { BaseUrl = "https://example.com", Timeout = TimeSpan.FromSeconds(42) }).Messages.Create(parameters);
```

A C# `with` expression builds the changed options, and the method that applies them is `WithOptions`.